**Q: I'm new to administering Claude Enterprise. What everyday changes will members notice around sharing, feedback and installing skills once we bring our own encryption key?**

Three changes apply in those areas once your Claude Enterprise organization uses a customer-managed encryption key (CMEK). Artifact sharing narrows: members can share artifacts within your organization, but not publicly. Response ratings are off, so members can't give Claude's responses a thumbs up or thumbs down.

The third change affects you as an admin. Skill and plugin security scanning is off, and you can't turn the setting on. Skills and plugins can still be installed, but they are installed without a scan.